# Code Review: A Nightly Claude Code Job That Hides Its Failures

The script under review runs Claude Code non-interactively with `-p`. The session is in auto mode, where a classifier reviews actions before they are approved automatically, and the team's requests travel through an LLM gateway.

```bash
claude -p "Update the changelog from this week's commits" > run.log 2>/dev/null
```

**Comment 1: keep stderr.** Auto mode can stop Claude after repeated responses that carry no safety verdict from the server. In a `-p` run, that stop ends the run and reports an execution error. This command uses the default text output, so the explanation, which begins `Auto mode is unavailable — the server returned no safety verdict`, prints on stderr, and the script discards it. Someone working interactively would have seen a warning in the transcript; here the log is the place to look. Suggested change:

```bash
claude -p "Update the changelog from this week's commits" > run.log 2> run.err
```

**Comment 2: subagent work may be partial.** If Claude hands part of the task to a subagent and the subagent is the one that reaches the no-verdict limit, the subagent halts before completing its job. Claude gets back whatever the subagent had produced, together with a note saying auto mode stopped it. Keep that case in mind when reading `run.log`.

**Comment 3: suspect the gateway if stops recur.** Since this job goes through a gateway, repeated `Auto mode is unavailable` messages in `run.err` are a reason to examine it. Check two behaviors: whether it cuts streaming responses short and whether it rewrites them. The same advice holds for a proxy.